The system prompt of a Claude customer support agent should carry role prompting, the text that gives Claude an identity and a job, such as acting as Eva, an assistant for Acme Insurance Company. Role prompting is the only exception to a broader guideline: Claude works best when the bulk of the prompt content is written inside the first `User` turn. The system prompt can look like a convenient way to keep instructions apart from the user conversation, but filling it with all the information is not the recommended layout.